**Q: Multi-shot prompting with Claude: does that mean sending the same prompt several times?**

No. The term refers to the number of examples inside a prompt, not to repeated requests. Multi-shot prompting means giving Claude multiple examples, each one a sample input paired with the output you want for it.

This approach suits tricky scenarios. Sarcasm in sentiment analysis is a good case: when you ask Claude to label tweets as positive or negative, a sarcastic tweet uses upbeat words to express a negative opinion. You can supply several input/output pairs, with sarcastic tweets among them labeled as negative, so that Claude sees how you want those cases handled.